The `/comp-analysis` skill in Anthropic's HR plugin ends its tips with one on confidentiality. It tells users to keep compensation data confidential because such data is sensitive. The skill adds the statement "Results stay in your conversation." The tip appears in a skill that can take uploaded CSV files and pasted comp bands as input.